**Will the API reject two user messages in a row if I send tool results and then an advisor reminder?**

No. Consecutive user messages are valid in the Claude Messages API, and that is the recommended shape for nudging an executor model to call the advisor tool (beta). In Python, where `results` is your list of `tool_result` blocks and `NUDGE_TEXT` is the reminder string:

```python
messages.append({"role": "user", "content": results})
messages.append({"role": "user", "content": NUDGE_TEXT})
```

Anthropic compared this with placing the reminder as a sibling block in the tool-results message, and on Claude Haiku 4.5 and Sonnet executors the two behaved equivalently. The separate message has the added advantage of keeping your reminder clearly apart from tool output.